No webhook will tell you that a single memory or a memory version changed in Claude Managed Agents (beta), since neither emits events. Notifications cover whole stores only. You can hear that a store came into existence, whether you made it or an Anthropic-operated process cloned one of yours, that it was archived, or that it was deleted. Subscribe to `memory_store.created`, `memory_store.archived` and `memory_store.deleted` for those three moments.